**`BetaCompact20260112Edit` and its partner flag**

`BetaCompact20260112Edit`, the compaction edit class of the Anthropic C# SDK, is used together with the beta flag string `compact-2026-01-12`. Both belong to the same beta `MessageCreateParams`, but in different properties. An instance of the class goes in the `Edits` list under `ContextManagement`, while the string goes in `Betas`. The request is sent to the Claude API with `client.Beta.Messages.Create`, since compaction is in beta.

```csharp
Betas = ["compact-2026-01-12"],
ContextManagement = new BetaContextManagementConfig
{
    Edits = [new BetaCompact20260112Edit()],
},
```